**New here. Finance wants to know how much each developer spends on Claude Code. Is there an API for that?**

There is. Call the cost endpoint of the Usage and Cost Analytics API, restrict it to the Claude Code product, and group by actor, meaning the identity that made each request. The endpoint is `GET /v1/organizations/analytics/cost`, and the parameters to add to your date range are:

```
products[]=claude_code&group_by[]=actor
```

Because the API is in beta, every request needs the `anthropic-beta: analytics-usage-cost-2026-08-24` header as well as `anthropic-version`.

A Claude Console organization has a second option, the Claude Code Analytics API. It reports Claude Code activity for each user along with an estimated cost.